Rogo, an AI platform for finance, defined success with Claude in three parts, according to Head of Product Strib Walker. The first was measurable improvement on its internal finance benchmarks. The second was production-grade quality on artifact generation, as graded by Rogo's finance evaluators. The third was a deployment that met the security, privacy, and compliance bar its customers require, at the speed they expect Rogo to move.